**Keeping a key pressed for up to 300 seconds**

Three hundred seconds is the longest that one call can keep a key held down in the computer toolset of the Claude beta Messages API. The call gives that time in `duration`, measured in seconds, and names the key or key combination in `text`, written in the syntax that the `key` action also uses.

```
duration: number   (seconds, maximum: 300)
text: string
```

The action that does this is `hold_key`, with `BetaComputerHoldKeyInput` as its input type.